**Credentials for Update Plugin Marketplace**

The Update Plugin Marketplace endpoint of the Claude API, which sets the default installation setting of an organization's own plugin marketplace, accepts an Admin API key that carries the `write:plugins` scope. In a curl request the key goes in the `Authorization` header as a bearer token. The endpoint is part of the Plugins API, offered to Claude Enterprise organizations only and not to Claude Platform (Claude Console) organizations or organizations with HIPAA readiness enabled.

```bash
-H "Authorization: Bearer $ANTHROPIC_API_KEY"
```